**Tracing a second step at login**

An employee tells Dana at the help desk that his company login to Claude involved a link as an extra step on Tuesday. Dana wants to check whether such a link was really used before she closes the ticket.

Anthropic's Compliance API keeps an activity type for this event. `sso_second_factor_magic_link` records that a single sign-on (SSO) second factor magic link was used. It is returned by the activity feed at `GET /v1/compliance/activities`, and the `activity_types[]` query parameter narrows the feed to it:

```
GET /v1/compliance/activities?activity_types[]=sso_second_factor_magic_link
```

Every such activity has an `actor`, and it may include `id`, `created_at`, `organization_id` and `organization_uuid`. A page can hold fewer than `limit` activities while more remain, so Dana continues paging until `has_more` comes back `false`.